**Q: What happens on macOS if srt is launched from inside another srt sandbox? Whose rules apply?**

Only the outer sandbox's rules. The Anthropic Sandbox Runtime (`srt`) README covers this where it describes the top-level `default` option, the setting (`"deny"` or `"allow"`) for whatever no configuration section names.

The situation is srt itself running inside any srt sandbox, where `SANDBOX_RUNTIME` is set and macOS refuses a second profile. The command then runs under the outer sandbox, so the inner configuration's rules are not the ones in force.